Two IdP groups' model lists never combine into one longer list on a Claude apps gateway, even when all matching policies are applied. Order in the `policies` list of `gateway.yaml` decides the result: whichever matching policy appears first and sets `availableModels` provides the entire list. The same whole-value rule covers other allow-lists, single values and blocks like `sandbox`. It is one of the merge rules of `policy_mode: layered` (Claude Code v2.1.316 or later on each replica), where every matching policy is merged onto those beneath it.